Humach and its AWS partner Innovative Solutions chose Claude in Amazon Bedrock for four reasons, which the Claude case study on Humach lists without naming a model version. Versatility meant handling multiple use cases within a single model family. On accuracy, they found better responsiveness and output quality than with other models. Integration referred to Bedrock availability, which simplified deployment and fit Humach's existing AWS infrastructure. Cost-effectiveness came from using one model family for multiple tasks, which avoided integrating disparate solutions.